Limiting a model's browsing to http(s) pages on a few hosts and their subdomains takes a function that closes over the host list. In the Anthropic Python SDK's browser toolset (`browser_toolset_20260801`), such a factory returns a `BetaURLPolicy`, whose first parameter is a `BetaURLContext`; both types live in `anthropic.tools.browser`. The code below illustrates the shape and is not fit for production. `MyBrowser` stands for your own driver class.

```py
import re
from urllib.parse import urlsplit
from anthropic.tools import ToolError
from anthropic.tools.browser import BetaURLContext, BetaURLPolicy

def example_policy(allowed_hosts: list[str]) -> BetaURLPolicy:
    hosts = [host for host in (entry.strip().lower().rstrip(".") for entry in allowed_hosts) if host]

    def policy(_context: BetaURLContext, url: str) -> None:
        if re.search(r"[\s\x00-\x1f\x7f]", url):
            raise ToolError("blocked: the address contains whitespace or a control character")
        with_scheme = url if re.match(r"[a-z][a-z0-9+.-]*:", url, re.I) else f"https://{url}"
        parts = urlsplit(with_scheme.replace("\\", "/"))
        host = (parts.hostname or "").lower()
        if parts.scheme not in ("http", "https") or not any(host == h or host.endswith("." + h) for h in hosts):
            raise ToolError(f"blocked: {url} is not on an allowed host")

    return policy

browser = MyBrowser(backend, url_policy=example_policy(["example.com", "iana.org"]))
```